An unpinned plugin marketplace in Claude Desktop on 3P gets predictable server traffic. Each device asks the git server for the latest commit, or requests `marketplace.json`, at most once every 10 seconds per marketplace. After any change, it clones the repository again or downloads the archives needed for the plugins it uses; before Claude Desktop 19.39161.0, it downloads every listed archive. In Claude Desktop 20.10192.0 or later, opening the page of a plugin the user hasn't added, with files in an archive or another repository, fetches the marketplace again and downloads that plugin to show its contents. The plugin isn't installed, and the download is deleted afterward.